An on-call engineer at a video-streaming startup has a rule that pages her when an event timestamped in the last few minutes shows someone accepting a security risk. One such event sits in the SIEM (security information and event management system), yet no page was sent.

The rule keyed on `created_at`. For an `org_security_control_attestation_updated` activity with `action` set to `attested`, that field is when the person attested, meaning recorded a statement about a security control. Security posture activities in the Compliance API Activity Feed can become queryable late, with `created_at` already in the past, so this one arrived outside the rule's window.

Alerts that detect Security posture changes can use the time the integration stored the activity instead. She can save that time alongside each new `id` and point the rule, matching `status` of `accepted_risk`, at it. An activity picked up by the 4-hour or daily 15-day re-read then counts as new.